# How to continue a Claude Code workflow after leaving the session

A dynamic workflow in Claude Code is a JavaScript script, written by Claude, that coordinates many subagents in the background. Backgrounding the session or exiting Claude Code during a run does not leave the run going by itself. It resumes only when Claude relaunches it with a `Workflow` call, which replays the run from the results it saved. The steps depend on how you left.

**If you backgrounded the session or chose `Move to background and exit`:**

1. Check the background session to see whether the run has continued.
2. If it hasn't, ask Claude in that session to relaunch the workflow.
3. Approve the relaunch if Claude Code asks. Whether it asks depends on your permission mode.
4. If agent view lists the session under `Needs input`, attach to the session and answer the approval prompt.
5. If the relaunch fails with `nothing to resume`, ask Claude to start the workflow over as a new run.

One kind of run can't be relaunched in the background session: a run Claude started from the path of a script file outside `~/.claude/projects/`, such as a script in your working directory.

**If you chose `Exit and stop tasks`, or `Move to background and exit` was never offered:**

1. The run stopped along with the session, and its saved results are kept under that session's directory in `~/.claude/projects/`.
2. Bring the session back from your shell:

```bash
claude --resume
```

3. Ask Claude to relaunch the workflow.

Use the resumed session, not a new one. A fresh session gives Claude no earlier run to relaunch, so the workflow starts over.